**PreToolUse**

PreToolUse is a Claude Code hook event that fires before a tool call. A hook is deterministic code that runs at a fixed point in the agentic loop, and a hook on this event runs while the call is still pending. That timing makes PreToolUse the enforcement primitive of Claude Code hooks: it can block a tool call before the tool runs. A guardrail that refuses a dangerous Bash command, for example, belongs on this event.